Opus 5.5 is the model behind Anthropic's research-preview agent that briefs users each morning, accepts tasks by message and works on its own computer in the cloud. That agent is Claude Duet. Anthropic states the connection in one line on the product's page, "Powered by Opus 5.5", placed next to the note on which plans include it.